**Found `ToolBash20250124` in the Java SDK for the Claude API. What's its sibling for editing files?**

`ToolTextEditor20250728`, a typed builder in the same package, `com.anthropic.models.messages`. It corresponds to this declaration of the text editor tool:

```json
{"type": "text_editor_20250728", "name": "str_replace_based_edit_tool"}
```

The digits differ from those of the bash class: `20250728` for the editor and `20250124` for bash, matching each tool's `type`. The other statically typed SDKs follow the same naming pattern, though the exact class name is worth confirming in the SDK you use. The tool has no `input_schema` to supply. Your Java code carries out each file command, after resolving the untrusted `path` and checking that it stays within the project root.